A second-grade teacher shares one tub of math manipulatives with the room next door and often comes up short on lesson day. He'd like a paper backup without having to think of asking.

Anthropic's `k12-lesson-plan-creation` skill anticipates this. If a lesson's Materials list names equipment the classroom has that a paper version can stand in for, such as coins, blocks, dice or a hundred chart, Claude is told to lead its closing message with a bolded offer to print it. The skill's example reads: "**This lesson uses base-ten blocks — want me to make a printable set in case yours are short?**"

The offer concerns equipment only. Anything whose content the lesson itself wrote, such as word cards, a source excerpt or a sorting mat with that lesson's categories, already ships with the package, so the teacher has those without accepting any offer.